**Gateway-managed Claude Code with Interactive sign-in**

**Gateway-managed Claude Code**, a switch in the Enterprise Admin Console, affects Claude Code in the terminal when it's on with **Interactive sign-in** and no identity provider. A provider that the developer or the computer set stays in use until the developer runs `/login` in Claude Code. After that, the session follows the gateway's own settings, and none of the console settings apply. In that setup, on a computer whose `forceLoginOrgUUID` lists the organization, Claude Code doesn't sign in to the gateway. It refuses prompts there unless the developer or the computer set a provider or `ANTHROPIC_BASE_URL`.